**I pay for Claude Max directly through Anthropic and I'm halfway through my month. If I upgrade to Team, do I have to cancel Max myself and lose the rest?**

No on both counts. When you upgrade in place to the Team plan from a Pro, Max, or Ultra subscription bought directly from Anthropic, the individual subscription is cancelled automatically. You also get a prorated refund for the unused part of your billing period. The refund is issued about 24 hours after your Team payment goes through, and depending on your bank it can take several more business days to show on your statement. Subscriptions bought through Google Play or the Apple App Store are handled differently.